**Who sets the retirement schedule for a deprecated Claude model**

Planning a migration starts with knowing who runs the platform in use. Where a partner operates the platform, the partner determines when a Claude model retires. Where Anthropic operates it, Anthropic's deprecation status is what counts. This split matters for teams using effort together with `budget_tokens` (the thinking token budget) on Claude Opus 4.5, since Anthropic has deprecated that model on the platforms it operates.